A support assistant built on the Claude API writes a multi-paragraph answer while a customer waits. If the application holds the reply until it is complete, the customer reads nothing until the final word exists. Delivering output as it appears lets reading start with the first visible piece. This is streaming, and it fits requests whose output a person is waiting on. Measure its effect on the time until the user first sees anything, and remember that a model which thinks first may still leave the opening seconds blank.